The model×effort frontier is the result of Step 2 of an eval-driven Claude cost-reduction search, where single models are tested at different effort levels for cost and score. It later serves as the bar for any multi-model topology, meaning a team of models sharing a task. A topology candidate has to beat that frontier. The test question is whether the team beats what the effort dial gives for free.